An "expires on" column is the last missing piece of a transcript browser that a developer is building for a furniture-design cooperative. For sessions run on members' laptops, the code adds six years to the session date. The developer is about to reuse that formula for work that ran in the cloud.

The formula doesn't carry over. Anthropic's Compliance API distinguishes two kinds of transcripts. Local session transcripts, from apps such as Cowork and Claude Code on users' machines, are stored for 6 years by default, or for the organization's finite custom conversation retention period if one is set. Remote session transcripts, which come from Cowork in the cloud and from Claude Tag, have no default retention period.

For remote rows, the browser should not compute a date from the 6-year figure. Anthropic's "Retention and deletion" guidance for the Compliance API covers those transcripts.